**`timeoutCheck` in the Zoom plugin's RTMS bot example**

`timeoutCheck` is the second keep-alive timer in the RTMS (Real-Time Media Streams) bot example of the Zoom plugin in anthropics/knowledge-work-plugins; the first, `keepAliveInterval`, sends pings. It runs every 1000 ms and measures the time since the last pong. Once that exceeds `config.keepalive_timeout_ms`, it clears both timers and closes the socket. The socket's `close` event clears both intervals as well.

```javascript
if (timeSinceLastPong > config.keepalive_timeout_ms) {
    console.error('[KEEPALIVE] Pong timeout, closing connection');
    clearInterval(keepAliveInterval);
    clearInterval(timeoutCheck);
    ws.close(1000, 'Keep-alive timeout');
}
```